A wealth advisor has installed the market-researcher plugin from Anthropic's anthropics/financial-services repository and wonders what to type to get Claude hunting for new stocks. He does not want to memorize a command. The plugin's idea-generation skill lists ordinary phrases as its triggers: "idea generation", "stock screen", "find ideas", "what looks interesting", "screen for", "new ideas" and "pitch me something". A trigger is wording that signals the skill should be used. The skill is meant for three kinds of task: looking for new ideas, running screens (filtering stocks by set criteria), and conducting thematic sweeps (searching for companies that benefit from a theme). The advisor could therefore ask "what looks interesting" among mid caps, or open a request with "screen for", and his wording would match the skill's stated triggers.